**`top_p` on Claude 4.7 and later: 0.99 exactly**

`top_p` accepts a single value, 0.99, on Claude 4.7 and later models and on Claude Mythos Preview under Claude API version `2023-06-01`. The field's description allows 0.99 or more, but on Claude 4.7 and later models a value of 1 returns a 400 error. The neighboring fields are just as tight on these models: `temperature` can only be 1, and `top_k` has no accepted value.